Failures in a Claude Managed Agents session (beta) are reported as events, so the loop that reads a session's stream is the place to catch them. The Python pattern builds a message with a conditional expression, shows it, and stops reading. If `event.error` is present its `message` is used, and otherwise the text is `"unknown"`. All of this sits in the branch for the event type `session.error`.

```python
with client.beta.sessions.events.stream(session.id) as stream:
    for event in stream:
        match event.type:
            case "session.status_idle":
                break
            case "session.error":
                error_message = event.error.message if event.error else "unknown"
                print(f"\n[Error: {error_message}]")
                break
```